# Worked Example: Tracing a Late Reconciliation Through the Close

Suppose a team follows the close-management skill from the finance plugin in Anthropic's knowledge-work-plugins repository, and one balance sheet reconciliation is unfinished at the end of T+3, the third close day after month-end.

**What T+3 called for.** The checklist has all balance sheet reconciliations completed that day, along with adjusting journal entries found during reconciliation and the intercompany reconciliation and elimination entries. It also schedules the preliminary trial balance and income statement, preliminary flux (variance) analysis on the income statement, and the investigation and resolution of material variances.

**Where the task sits.** In the skill's five-level dependency map, balance sheet reconciliations are in Level 3 and need all journal entries posted. They share that level with intercompany reconciliation (both sides posted), adjusting entries and the preliminary trial balance.

**What waits on it.** Level 4 depends on Level 3. It holds the tax provision, which needs finalized pre-tax income, plus the equity roll-forward, consolidation and eliminations, draft financial statements and preliminary flux analysis. Level 5 then holds management review, final adjustments, hard close and period lock, the reporting package and forecast updates.

**Which T+4 work is exposed.** T+4 covers income, sales and property tax provision entries, the equity roll-forward for stock compensation and treasury stock, and the soft close, meaning all journal entries are finalized. Draft P&L, balance sheet and cash flow statements, detailed flux analysis with variance explanations, and management review of statements and key metrics fall on the same day.

**Why the date matters.** The skill says the critical path determines the minimum close duration. Its typical path runs from cash/AP/AR entries to subledger reconciliations, balance sheet reconciliations, tax provision, draft financials, management review and hard close. The late reconciliation belongs to the third of those seven steps.